A game studio translates item descriptions in bulk. The developer's script submits the strings in the evening and exits, and a second script collects the translations the next morning. A teammate asks where the text sits in between, given that nothing on their side is running.

It sits on the server. The studio uses Claude's Message Batches API, where Messages API requests are processed asynchronously: answers do not come back immediately, and the client polls for status and fetches results later. That design requires server-side storage of both inputs and outputs until the batch completes and its results are retrieved.

Request and response data is stored for up to 29 days after batch creation, so a morning pickup falls well inside the window. Once the translations are saved, the second script can remove the processed batch with `DELETE /v1/messages/batches/{batch_id}`.